A higher Claude model tier at low effort can turn out both cheaper and better than a lower tier's setting, yet a search that starts low has no trigger to look upward when quality is acceptable and only cost is high. Developers trimming an app that has a current-generation model and a tuned prompt can still lower effort step by step from where they are. They pair that steady-state sweep with a mandatory single next-tier-up-at-low probe.